Leaving issues unaddressed for two months can cost a Model Context Protocol (MCP) SDK its support tier. So can four weeks of continuous compliance test failures, detected by automatic validation: for a Tier 1 SDK it is enough that tests keep failing, while for a Tier 2 SDK the threshold is 20% of the tests. These rules make up the tier relegation process of SEP-1730, created on 2025-10-29 and kept as a historical record that does not reflect later protocol changes.